File transfers with connectors, Claude's feature for sending a user's files to supported connected apps and saving files that those apps offer, are on for three plans: Pro, Max, and Ultra. This differs from Team and Enterprise plans, where the same feature remains off until an owner turns it on.